The type checker in a fitness app's Python backend rejects two lines: the `status` key on a tool result and a new entry in `tools`. Its developer wants Claude Sonnet 5.5 (`claude-sonnet-5-5`) to keep coaching while a workout video is analyzed, and he has begun silencing the errors with casts.

Both lines belong to async tools on the Claude Messages API (Claude Opus 4.8 and newer). The `status` field marks a call as still running, and the entry declares the wait tool, which Claude calls when it has nothing else to do until a result arrives:

```json
{ "type": "wait_20261101", "name": "wait" }
```

The latest version of the Anthropic SDK has types for `status` on `tool_result` and for the wait tool, while an older installed version may lack them. Upgrading to the latest SDK fixes this. A coding assistant working in his project should ask him before upgrading.